**Does Anthropic supply the browser?**

*Excited to have Claude click through our staging site! Does the browser use tool come with a hosted browser, or is that computer use?*

Neither tool has Anthropic run the actions for you. With the browser use tool, Claude navigates, reads, and interacts with webpages in your own browser environment, so it matches a staging-site walkthrough. The computer use tool targets a desktop environment, where it takes screenshots and controls the mouse and keyboard. The Claude API classes both as Anthropic-schema client tools. That label means Anthropic publishes the schema and trains Claude on it, while your application carries out each call and sends back the `tool_result`.